A contract does not have to be uploaded as a file to be prepared for signature in Anthropic's legal plugin. A plain-language reference to a recently finalized contract works, and so does a link to a document kept in cloud storage or a contract lifecycle management system (shown as the placeholders `~~cloud storage` and `~~CLM`). PDF and DOCX uploads are also taken. These three inputs make up Step 1 of /signature-request, from the anthropics/knowledge-work-plugins repository.